An illustrator with Claude Max remembers giving a heart to a clever color-palette artifact months ago and can't find it again. He also wants a record of which of his own pieces he submitted for display.

A Claude data export holds both records. It includes his Claude profile, a list of the artifacts he added or asked to add to his profile or Explore, and his hearts. Each heart shows when he gave it, plus the artifact's link if that artifact is still public. If the palette tool is no longer public, its entry will show when he gave the heart but no link. He can request the export by clicking "Export data" under Settings > Privacy on the Claude web app or Claude Desktop.